Azure hosting narrows the choice to one when a Microsoft Foundry deployment needs Claude to read URLs. Such deployments support only the basic web fetch tool, the single version that lacks dynamic filtering (code-based reduction of fetched content before it reaches the context window). Its version string is `web_fetch_20250910`. The restriction is tied to hosting rather than to Foundry as a whole: a Foundry deployment hosted on Anthropic can use every web fetch version, including `web_fetch_20260209`, `web_fetch_20260309` and `web_fetch_20260318`.